**Questions and answers: is the AlloyDB plugin for Claude relevant to a task?**

**Which database does the AlloyDB plugin work with?**
It works with AlloyDB for PostgreSQL, which is the only database named in the plugin's marketplace description.

**Is the plugin only for databases that already exist?**
No. Creating an AlloyDB for PostgreSQL database is the first of the three actions in its description. Connecting and interacting are the other two.

**Does it reach the data, or only the database itself?**
It reaches both. According to its listing, users can interact with an AlloyDB for PostgreSQL database and with its data.

**Has Anthropic verified it?**
Yes. AlloyDB carries the "Anthropic verified" label in the Claude plugin marketplace.

**Where is it listed?**
The plugin has its own page in the Claude plugin marketplace on claude.com, at https://claude.com/marketplace/plugins/alloydb.

**How many installs does it have?**
The marketplace page showed 903 installs for AlloyDB at the time it was recorded.

**When does the plugin match a task?**
It matches when the task is to create an AlloyDB for PostgreSQL database, to connect to one, or to interact with one and the data that it holds.